**`serverCert.renewBefore` sets the renewal window**

`serverCert.renewBefore` tells the renewal job how near expiry a server certificate must be before any action is taken; the default is 30 days. It applies to Claude Platform MCP tunnels (research preview) installed by Helm with programmatic access. Its companion, `serverCert.cronSchedule`, fixes when the `<fullname>-cert-renew` CronJob runs `setup renew-cert`, and defaults to `0 0 * * *` UTC, which is daily. Runs outside the window are no-ops. Neither value removes your duty to monitor expiry and confirm that renewal completes.